**Q: Which binary and Docker platform for the Claude apps gateway image on Fargate? Graviton possible?**

The AWS example (a working example rather than a supported production deployment) places the `linux-x64` glibc binary at `./claude` in the build context and builds for `linux/amd64`:

```bash
docker build --platform=linux/amd64 \
  -t "${ACCOUNT_ID}.dkr.ecr.${AWS_REGION}.amazonaws.com/claude-gateway:<version>" .
```

Whatever platform you build has to match the ECS task definition, and the example's definition runs `linux/amd64` with `cpuArchitecture` set to `X86_64`.

Graviton, meaning Fargate on ARM64, works too, provided you change three things together. Use the `linux-arm64` binary, build with the `linux/arm64` platform, and set `cpuArchitecture` to `ARM64` in the task definition.